A new SMART login is required once per session or host whenever the access token has expired, because the refresh token is never persisted: it lives in memory, and no OS keyring is used. What does persist is the base URL and the access token (TTL ≤1h), written to `os.tmpdir()` in an ownership-checked file with 0600 permissions so that a respawn of the stdio subprocess by the host keeps the connection. This is how mcp-server-fhir, the FHIR server in anthropics/healthcare, stores session state.